**`usage.list_cost` in Managed Agents**

`usage.list_cost` is the token cost at public list rates, computed server-side by the Managed Agents beta API. It appears at two levels: on the session and on each of the session's threads, which in a multiagent run are the orchestrator's thread and the workers' threads. Every thread carries a cumulative `usage` object, so cost attribution is built in. In the Python SDK:

```python
session_usage = client.beta.sessions.retrieve(session_id, betas=BETAS).usage
print(session_usage.list_cost)
for t in client.beta.sessions.threads.list(session_id, betas=BETAS):
    print(t.usage.list_cost)
```